External content can be synced into Claude chats through a connection called a sync source, and the Claude Compliance API logs the changes to it. In the `GET /v1/compliance/activities` feed, disconnecting one is `claude_chat_sync_source_deleted` and altering its configuration is `claude_chat_sync_source_updated`. Connecting one in the first place is `claude_chat_sync_source_created`.